**Do I need PKCE if my connector uses a pre-registered OAuth client with a secret? I thought it was only for dynamically registered public clients.**

You need it whichever way the client was registered. When Claude signs a user in to a remote MCP server with OAuth 2.0, it sends a PKCE (RFC 7636) `code_challenge` together with `code_challenge_method=S256` on every authorization request. That is true for Dynamic Client Registration, for a Client ID Metadata Document, for Anthropic-held client credentials, and for credentials a customer enters at connection time. Your authorization server therefore has to support S256 PKCE. The requirement applies across claude.ai, Claude Desktop, Claude mobile, Claude Code, and Cowork, since they all share the same authentication infrastructure.